**I'm new to legal AI tools, so forgive the basic question. If the Claude for Legal privacy plugin writes me a memo, can I treat what it says as the legal answer?**

No. The README for the `privacy-legal` plugin in Claude for Legal states that every output is a draft for attorney review, "cited, flagged, and gated", and not a legal conclusion.

It divides the labor explicitly. The plugin's share is to read the documents, apply your playbook (the positions your team takes), find the issues and draft the memo. The lawyer's share is to review that draft, verify it and decide. A memo from the plugin is therefore material for an attorney to check, and the decision stays with that attorney.